A private equity associate receives a spreadsheet an hour before a partner meeting. Where the price grid should be, a note asks him to open a menu in Excel and generate the numbers himself.

Anthropic's dcf-model skill, from the financial-services GitHub repository, treats that note as an error. For the skill, a sensitivity table in a discounted cash flow (DCF) model is a simple grid with a formula in every cell. It is not Excel's Data Table feature (Data → What-If Analysis → Data Table), which the skill describes as a specific Excel tool that can't be used. A placeholder telling the user to run Data Table is wrong because it requires manual intervention, so the model is neither immediately usable when delivered nor client-ready. Claude is instead told to write into each cell a formula that recalculates the full DCF.